# Decision guide: does an empty list mean nothing changed?

A `ccr_agent_proxy_profile_updated` activity in the Compliance API feed (`GET /v1/compliance/activities`) describes an update to a Claude Code agent proxy profile, a reusable bundle of access policy. Some of its lists can be empty even though something changed.

**`repos_added` and `repos_removed` are empty.** Check the modes in the same `github_access_changes` entry. `access_mode` is the mode after the change: "none" for no access, "list" for an explicit repository list, or "all". The last is a legacy value for policies older than the per-repository grant requirement, and it cannot be assigned any more. `previous_access_mode` is there only if the mode changed. If "all" is involved, both lists are empty because that mode grants every repository whatever the explicit list says.

**An ID is in `read_only_repo_ids_added` but not in `repo_ids_removed`.** That field holds up to 100 repositories that became readable but not writable. A formerly writable one is repeated in `repo_ids_removed` except when the access mode was "all".

**`read_only_repo_ids_removed` is empty.** It is always empty when `read_only_repo_count` is not included. Otherwise it names up to 100 repositories that stopped being read-only, by becoming either writable or unreadable.

**`plugin_ids_added` is empty.** Perhaps no plugin was added, but this sorted list of up to 100 identifiers may also be empty where customer-managed encryption keys are used, or where that is not known. Consult `plugin_ids_incomplete`:

- True: plugin changes may be missing, for the encryption reason or because of a cap, a non-plugin entry, automatic additions when a credential was connected, or an undeterminable change.
- False: neither list is flagged as incomplete. This is also the value when the update did not set plugins.
- Absent: events recorded before these fields existed do not carry it.